Subagents are the right multiagent option in Claude Managed Agents (beta) in two cases: the agent should follow up with a helper after that helper reports, or it needs specialists that you list, each with a system prompt and tools of its own. Two limits apply. Delegation goes one level deep and no further. A session can also hold no more than 25 child threads at once, counting idle ones, although advisor threads and the threads of a workflow run are left out of that count.